A DevOps engineer at a media company already sends everything to Grafana Cloud. He pastes its ingest address and an access token into the telemetry settings for the Claude add-ins in Word and Excel, and no data appears.

Claude for M365 exports from each user's browser, so the endpoint has to answer CORS preflights, the permission checks browsers make before cross-origin requests. Managed OTLP ingest endpoints such as Grafana Cloud are designed for server-to-server export and generally do not answer them. The fix is to run his own OpenTelemetry Collector, configure the `cors` block on its OTLP HTTP receiver to cover `https://pivot.claude.ai`, point the add-in at it, and have it forward to Grafana Cloud. His collector then makes the authenticated call to the backend. The backend token can come out of the export headers, which reach the browser of every signed-in user.